**I inherited a script with a bare `except Exception` around its Claude API call. What categories should I split it into?**

With the latest version of the Python SDK, four branches make a complete handler: one error code, one HTTP status, no response at all, and every remaining error response.

```python
import anthropic

client = anthropic.Anthropic()

try:
    client.messages.create(
        model="claude-opus-5-6",
        max_tokens=1024,
        messages=[{"role": "user", "content": "Summarize this ticket"}],
    )
except anthropic.EnforcedSpendLimitReachedError as e:
    print("Monthly spend cap reached:", e.api_message)
except anthropic.RateLimitError as e:
    print("Other 429:", e.request_id)
except anthropic.APIConnectionError:
    print("Connection failed")
except anthropic.APIStatusError as e:
    print(e.status_code, e.type, e.api_message)
```

`APIConnectionError` covers network failures and timeouts. By the time any of these branches runs, the SDK has already made its own retries, if any, and they have failed.